**Q: We've had the Claude in Slack app installed for a while now and people like it. Is this Claude Tag thing a separate add-on that runs alongside it, or does something change for us?**

Claude Tag is a replacement for the existing Claude in Slack app, according to Anthropic. It is the newer way of working with Claude in Slack, in which people tag @Claude in a channel and delegate tasks to it. Anthropic's announcement of June 23, 2026, which introduced Claude Tag in beta for Team and Enterprise customers, said that admins could opt in to migrate within 30 days. The move was therefore described as an opt-in step, and the people who could take it were admins.